A developer writing an inactivity report for a law firm's Slack rollout converted every empty value to zero, and then flagged a busy paralegal as never having used Claude there.

The report read `claude_tag_metrics.active_day_count` from List User Activity (`GET /v1/organizations/analytics/users`, Claude Enterprise plan, `read:analytics` scope). This field counts days of Claude Tag activity in Slack for users with a linked Claude account, and a null in it does not mean inactivity. It is null when Claude Tag data cannot be read for the request. When the data can be read, a row filtered by project (a `project_id` value in `filter[]`) shows 0, and any other row is null if no covered day was measured. The developer should keep nulls as unknown and avoid judging Slack activity from project-filtered rows.